An MCP client would rather decide once, at subscribe time, whether an event type supports replay than test every delivery. That works only if a server does not alternate between giving a stream position and giving `null` for the same event type. SEP-3415, the Events extension proposal (created 2026-10-05, status Final), therefore says servers SHOULD be consistent about the `cursor`: always non-null for a type that ever returns a non-null value, and always `null` for one that returns `null`.